Half the staff at a relief charity use the new AI assistant daily, and the other half gave up after a week. The training manager wants to know why, and which tasks to promote next.

Nayid Orozco, who manages Prosper Global's Claude deployment, offered advice for humanitarian organizations in Anthropic's "Claude for Nonprofits" Q&A. On the split, Orozco said the difference between people who love the tool and people who bounce off it "is almost always whether someone showed them how to use it well." The remedy is to invest early in training and shared prompts.

On task choice, Orozco advises picking work that is high volume or has a high cognitive load, because that is where the value shows up fastest. One condition goes with it: keep a human in the loop for anything that affects a person's safety or dignity.